Going from an empty Python script to a live Claude Managed Agents run means producing two IDs and then pairing them. The environment ID comes from `client.beta.environments.create`, and the agent ID comes from `client.beta.agents.create`. Pairing happens in the last step, `client.beta.sessions.create`, where `agent` names the agent and `environment_id` names the environment. Skipping the agent step is not an option, since a session requires an existing agent. With `client` as an `anthropic.Anthropic()` instance and both objects already made, the joining call reads:

```python
session = client.beta.sessions.create(
    agent=agent.id,
    environment_id=environment.id,
    async_tools={"type": "enabled"},
)
```